A developer whose task doesn't match a single template, say a coding assistant that must also remember earlier sessions, is free to borrow from more than one. That works because Anthropic-provided tools on Claude Platform are designed to cooperate and cover complementary workflow stages, where one discovers or gathers and another acts or processes. The familiar tool combinations (research, coding, cite-then-fetch, long-running with memory, computer use and browser use) are offered as places to begin rather than fixed rules.